An IT infrastructure manager and a warehouse trainer are both asked to confirm that their areas are prepared for an agent build, and neither knows what "prepared" covers. The readiness checkpoint in the playbook of Anthropic's forward deployed engineering (FDE) team, published December 7, 2026, in "How Anthropic's engineers turn ideas into AI agents," spells out both items. For the manager, "systems and environments" means source systems and APIs named, credentials and network paths confirmed, and a test environment that mirrors production, so neither the MCP servers nor the prod environment is blocked later. For the trainer, "process knowledge" means current standard operating procedures (SOPs), documented decision logic, and the edge cases that experienced people handle by instinct. Each item must be in place or have a firm date before a dedicated team is assigned.